Who is reading the output, a program or a person watching events come in? For lists and streams in the Anthropic CLI (`ant`), the answer decides the format. A program should avoid YAML there, since `ant` 2.17.0 turns that output into a single YAML list; its setting is `--format jsonl`. Someone following a live `stream` event by event uses `--format yaml`, and must not add `-r`.

```sh
ant beta:sessions:events list --session-id session_01... --format jsonl
```